After opening the Google Play Store app and tapping the profile icon, a person updating Claude for Android needs to reach the Updates available area, which holds the "See details" option and leads to the "Update" button for the app. One tap connects the profile icon step to that area. The option to pick at this point is labeled "Manage apps & device."